Whose account is involved? If a developer's product only calls Claude with the credentials of the developer's own organization, no OAuth app is required. If instead the product's users are already Claude users, and the goal is to spare them a new password at sign-up or to let their organization cover usage, the tool for the job is Claude Platform OAuth. That service is in beta, so its endpoints, parameters, and behavior can still change.